Chunking text, working with text embeddings, searching with BM25 lexical search, reranking results and applying contextual retrieval are all lesson topics in "Claude with Amazon Bedrock" on Claude Academy. The course teaches them next to the full RAG flow, its implementation and a multi-search RAG pipeline. RAG stands for Retrieval Augmented Generation, and the module that holds these lessons is named "Retrieval Augmented Generation".